A contractor maintaining a hospital cafeteria's ordering app has one catch-all handler for failed Claude API beta calls. The kitchen manager would like the app's logs to separate a malformed request from a sign-in failure or a billing problem, so the contractor needs to know how error kinds are distinguished in the types.

In the Claude API's Beta reference, `BetaErrorObject` is a union type, meaning that a value of it takes the form of one of several variant types:

```
BetaErrorObject = BetaInvalidRequestErrorObject or BetaAuthenticationErrorObject or BetaBillingErrorObject or 6 more
```

The three named variants match the categories that the manager asked about. Six more variants exist besides them, for nine in total. The contractor writes one branch for each of the three named types and keeps the catch-all handler for the remaining six.